A design system made from code-ready headless components (Radix, shadcn, Base UI), together with design tokens collected in a theme, is something a user can assemble with a design plugin for Claude. The plugin that enables this is Subframe, a visual design tool built on HTML and CSS and listed in the Claude marketplace.